**Clearing several small chores at once**

On Friday afternoon, open-source maintainer Noor has three unrelated chores: a flaky test, stale API docs, and a messy logger. She has been feeding them to one terminal session in sequence and waiting for each to finish.

Claude Code cloud sessions let her run them side by side. Each `claude --cloud` command creates its own cloud session that runs independently:

```bash
claude --cloud "Fix the flaky test in auth.spec.ts"
claude --cloud "Update the API documentation"
claude --cloud "Refactor the logger to use structured output"
```

The three tasks execute in parallel, and they count toward her plan's usage limits like the rest of her Claude Code usage. When a session completes, Noor can create a PR from claude.ai/code, or teleport the session, meaning pull it into her terminal, to continue working there.